**Claude Code was filing an issue through a claude.ai connector and said the connection closed before the tool call was answered. That means it failed, so I can just retry, right?**

Don't retry yet, because the call may have succeeded. The message looks like this:

```text
MCP server "<name>" connection closed before the tool call was answered. The tool may have run: check whether it did before running it again.
```

It appears when a tool call to an HTTP MCP server or a claude.ai connector loses its connection before the server answers. Claude Code can't tell whether the tool ran. Repeating the call could repeat the action, which in your case means a second issue. First open the service the tool acts on and check whether the issue is there.